**Approval gates in Claude Managed Agents: built-in tools only? Most of my risky calls go through MCP servers and tools I defined.**

Permission policies cover all three kinds of tool: built-in, MCP and custom. They are settings that control what happens to each call the agent makes to those tools.

A call can be handled in one of three ways. It is allowed, it waits for your approval, or it is checked by the server. An MCP tool call that deletes records, or a custom tool call that issues a refund, can therefore be held until you approve it, just as a call to the built-in bash tool can.